**Q: We work with files that have one JSON object per line. Did the Anthropic Ruby SDK ever get support for that format, including uploading it?**

It did. That format is called JSONL (JSON Lines), and the Anthropic Ruby SDK (anthropic-sdk-ruby) added JSONL support in version 0.1.0-alpha.1, released on 2025-04-08. Uploads were covered too: the same release added support for JSONL uploads and, as a separate feature, for streaming uploads.

Encoding also became broader in 0.1.0-alpha.1. The SDK began allowing all valid JSON types to be encoded. All four changes shipped together in that April 2025 alpha release.